**Q: I figured middleware always has to call `$next` exactly once. Does that rule out serving a cached response from it in the Anthropic PHP SDK?**

Once is only the ordinary case. Middleware is your code wrapped around each HTTP request that the Anthropic PHP SDK's client sends, and `$next` is the closure that executes the remaining middleware and sends the request. How often you invoke it decides what happens:

- **One call** passes the request along.
- **No call** lets you return a response of your own, which is how you would serve a cached one.
- **Several calls** send follow-up requests, for instance in a custom retry.

So caching fits: return the stored response when you have one, and otherwise return `$next($request)`.